The time zone is the coarse location metadata that Claude Desktop on 3P can give Claude; a city or region is never provided, in either state of the setting. Sharing the time zone is the default, and individual users may opt out under Settings → Privacy. An administrator can disable it by writing `false`, after which users have no way to enable it themselves. The boolean key behind this is `locationMetadataEnabled` ("Location metadata", since 20.10192.0).